**`Skipping connection (recent failure cached; retries automatically in 15 min, or edit the plugin config to retry now)`**

This Claude Code plugin message means that a connection failed recently and that Claude Code has cached the failure, so it is skipping the connection for now. You have two options. Wait, and Claude Code retries automatically in 15 minutes. To retry without waiting, edit the plugin config.